Only the data that a person is entitled to is visible when that person analyzes a portfolio in Claude by way of Omega Point, the investment intelligence platform. Sign-in uses the individual's own credentials. An account with Omega Point is therefore needed before using the integration, and the company states this requirement in the marketplace listing for its Omega Point connector.